**Checking transferred cell type labels**

After scANVI predicts cell types for query cells from an annotated reference, the predictions can be checked in two ways. One check asks how confident each prediction is, filtering cells on the prediction score. The other asks whether cells given a label express the known marker genes for that type. Confidence filtering and marker validation are the two checks listed under "Quality Control for Predictions" in the scvi-tools label transfer reference, a file in the bio-research plugin of Anthropic's knowledge-work-plugins GitHub repository.